`workspace_created_incomplete` is a Claude API Workspaces error sent with HTTP status 503. It says that the Workspace was created, but some of what the request asked for did not take effect, or may not have. The create request should not be sent again. What to do with the Workspace is stated in the error's `message`, and the Workspace is identified by `workspace_id` in the `details` object, whose type is `WorkspaceCreatedIncompleteErrorDetails`:

```
error_code: "workspace_created_incomplete"
workspace_id: string
```